After Anthropic's directory rejects a plugin submission, scanning of that submission stops, and it stays stopped until the developer resubmits. Getting checked again starts with the reviewer's feedback: anything the reviewer asked for appears under **Requested changes**, on the plugin's **Review** tab in the developer portal (claude.ai/directory/manage). The developer then changes the plugin and pushes the fix to GitHub. The final action, which makes the directory run all of its checks once more, is selecting **Resubmit for review** on the **Review** tab.